**Q: I'm new to public sector IT and keep hearing about Claude for Government. What is it, and does it lag behind what businesses get?**

Claude for Government is Anthropic's platform for federal and state agencies. It delivers Claude's coding and agentic work capabilities through a FedRAMP High authorized environment. On your second question, Anthropic says that agencies access capabilities comparable to those of its commercial customers, without compromising compliance requirements. Anthropic also says new capabilities generally arrive on the commercial release cadence, meaning the schedule on which commercial customers receive them. Note the wording: Anthropic describes the capabilities as "comparable" and says they "generally" follow that cadence, which is not a promise that every feature is identical or arrives on the same day.